Four rendering backends of the Zoom Meeting SDK for Windows are ranked from lowest to highest as GDI, D3D9, D3D11 and D3D11 FLIP. The highest-ranked one needs a dedicated child HWND, meaning a child window of its own, which matches how Custom UI mode places SDK child windows inside the app's parent. That need comes from the swap effect the FLIP model uses, `DXGI_SWAP_EFFECT_FLIP_SEQUENTIAL`.